Kenji, an engineering lead, loses time in two places. In his project channel, people ask "what did we decide about the API?" and he scrolls back to find out. In the incident channel, reports arrive faster than anyone compares them.

Claude Tag helps in both once automatic replies are on, so that Claude can respond without an @-mention. In the project channel, Claude finds the API decision and answers. When someone follows up with "how does that affect the mobile work?", Claude connects the decision to that work, which speeds up the conversation without anyone having asked it to join. In the incident channel, Claude reads the reports as they come in, spots a pattern and flags it for the team.

Kenji can give Claude a job in each channel that says which messages to pick up, or tell it to chime in whenever it has something useful.